# Runbook: finding what a Managed Agents session left behind

**When to use it.** Someone asks which files belong to a particular Claude Managed Agents session, and you have the session ID. Managed Agents is in beta.

**Background.** The Claude Files API is out of beta and normally takes no beta header. Session-scoped listing is the exception. Once `files.list` is filtered by `scope_id`, the request requires `managed-agents-2026-04-01`, and each route below needs you to provide that value.

**From a terminal.** Use the `ant` CLI with the `--beta` flag added:

```bash
ant beta:files list --scope-id "$SESSION_ID" --beta managed-agents-2026-04-01
```

**From an HTTP tool.** Filter the file listing by `scope_id` and put this header on the request:

```
anthropic-beta: managed-agents-2026-04-01
```

**From a TypeScript script.** Give the session's ID as `scope_id` and name the beta in the same call. The SDK's `client.beta.files` namespace does not attach this header for you.

```typescript
const listing = await client.beta.files.list({
  scope_id: session.id,
  betas: ["managed-agents-2026-04-01"],
});
```

**If the listing does not work as expected, check these first:**

1. The scope value is the ID of the session you were asked about.
2. The flag, header or `betas` entry is present and reads exactly `managed-agents-2026-04-01`.
3. The command was not adapted from an unfiltered file listing, which needs no beta header and so would have had none to copy.